Finding math questions that match particular topics and standards, assembling sets of quizzes, and bringing out where students are strong and where they hold misconceptions are the uses named on one plugin page in the Claude marketplace. That page belongs to Eedi. In the listing's words, users can "Quickly find questions that are aligned to your topics and standards, build sets of quizzes, and reveal student strengths and misconceptions."